A graduate student uses Claude Code on his lab's Mac to tidy up analysis scripts. Partway through a task, Claude Code reports `git is not installed on this Mac`, and he wonders what he has to install and where the command goes.

The fix takes three steps. First, he opens Terminal and runs:

```bash
xcode-select --install
```

Second, he finishes the installation that the command starts. Running the command alone isn't enough, because git comes from the developer tools, and the only git Claude Code found was Apple's stand-in at `/usr/bin/git`, which it declines to start. Third, once the installation is complete, he goes back to Claude Code and retries whatever he was doing when the message appeared.